An invalid file ID error in the Claude Compliance API is a 400 `invalid_request_error` saying that the ID in the request path is not in a form the endpoint accepts. It reads `Invalid claude_gen_file_id format` on `/v1/compliance/apps/chats/generated-files/*` and `Invalid claude_file_id format` on `/v1/compliance/apps/chats/files/*`. First confirm that the endpoint suits the kind of ID. If it does, the ID was truncated or altered, and the fix is to copy it afresh from the response that returned it.